Recipe submissions on a community cookbook site vary from three lines to several pages, and the developer behind it has been guessing their size by dividing the character count by a fixed number. She wants a real measurement of how many tokens each submission amounts to when Claude reads it.

The Claude API offers that measurement through its `count_tokens` endpoint, reached with `POST /v1/messages/count_tokens`. A token is the unit in which a model's input is measured, and this endpoint returns accurate counts against Claude models. She sends the recipe as a user message, together with the ID of the model that will later process it, and reads `input_tokens` from the response.

```python
from anthropic import Anthropic

client = Anthropic()
resp = client.messages.count_tokens(
    model="claude-opus-5-6",
    messages=[{"role": "user", "content": recipe_text}],
)
print(resp.input_tokens)
```

The model ID matters because counts are model-specific.